Claude learns which tab a page opened in from information that your application returns. With the browser use tool on Claude Platform, the `tool_result` for a `navigate` call reports the loaded tab, as in this example giving its ID, title, URL, and active status:

```json
{
  "type": "browser_state",
  "tabs": [
    {
      "tab_id": "tab-1",
      "title": "Documentation",
      "url": "https://example.com/docs",
      "active": true
    }
  ]
}
```

A text block such as "Navigated to https://example.com/docs" may accompany it. The content block that holds the tab details has the type `browser_state`.